**Ownership rule for allowed link URIs**

The allowed link URIs list, which names the destinations a connector in the Claude Connectors Directory declares so that Claude can skip its link confirmation prompt, accepts only entries the submitting organization owns. That rule applies to every origin and every URI scheme. Third-party domains may not be listed, and neither may schemes registered to apps the organization doesn't publish. Entries it doesn't own are removed during review.